A database column at a craft-supplies marketplace has a check constraint: Claude project IDs must match `^claude_proj_`. Inserts started failing once a merchandising team created a project whose ID begins with `chan_`.

The new ID is valid. In the Compliance API for Claude Enterprise organizations, classic projects (bundles of chats) have IDs starting with `claude_proj_`, while projects in the new projects experience, where Claude coordinates work in one ongoing conversation, have IDs starting with `chan_`.

Widening the pattern to allow both prefixes is still the wrong fix. Project IDs are opaque strings, so the column should store them as plain text with no format check. The chat, file and project endpoints that read a project by ID accept either form, so the stored value can be passed straight back. When the application needs to know a project's kind, it reads the `is_coordinated` field.